An intellectual property team can be on either side of a cease-and-desist letter: asserting rights against an infringer, or defending against a demand that has arrived. For the asserting side, `/ip-legal:cease-desist --send` writes a demand letter matched to the team's enforcement posture. For the defending side, `/ip-legal:cease-desist --receive` turns the incoming letter into an options memo that ends in a recommendation. Both commands are modes of one skill, `cease-desist`, in the `ip-legal` IP Counsel plugin of Anthropic's `anthropics/claude-for-legal` repository.